An estimator at a general contracting firm gets a set of PDF drawings from an architect on a Friday and needs a priced proposal in the client's inbox early the next week. His usual routine is to measure the plans in one program, look up unit costs in a spreadsheet, and retype everything into a separate quote document.

The Assemble Pro plugin, made by Assemble Pro and listed in the Claude marketplace as Anthropic verified, covers those three steps. It measures PDF drawings, so quantities come from the plans he was sent. It prices jobs from his own library. It then builds and sends estimates in Assemble, so the finished proposal goes out from there. The plugin's purpose is construction takeoff and estimating, which is the measuring and pricing work he does for each bid.